What Claude can see in New Relic depends on the permissions of the New Relic user who made the connection. Accounts or data that are closed to that user stay out of Claude's view as well. Access is limited to reading, too, with no ability to modify anything. Both limits are stated in the marketplace listing for the New Relic connector, the integration that links Claude to New Relic.